While sketching the screen for a chess coaching app, a developer has to decide what players see after asking Claude why a move lost. Should the reasoning panel fill in before the verdict, or appear underneath once everything is done?

Anthropic's Claude Platform example "Streaming thinking summaries" gives an order to follow. A summary of Claude's thinking comes first and is shown as it arrives. Claude's answer follows. Thinking is the work Claude does before it answers, and the player gets to read about it while waiting for the verdict.

The layout should allow for an empty panel, because with adaptive thinking Claude determines for each request whether to think. Setting `display` to `"omitted"` is the opposite design: the Claude API sends no thinking text ahead of a streamed answer, so the answer can start sooner. The full thinking is billed with any `display` value.